A systems administrator at a publishing house runs a script to change an editor's Claude spending cap, and the call is refused. She rechecks the path and finds no typo.

The response has HTTP status 403 and this error code from the Claude API's beta Spend Limits API:

```
error_code: "spend_limits_admin_api_writes_not_enabled"
```

The code `spend_limits_admin_api_writes_not_enabled` means that the organization cannot retrieve, set or delete spend limits with an Admin API credential. Although the name mentions writes, the restriction covers retrieving a limit as well as setting or deleting one. It is stated about the organization and that kind of credential, which explains why her path was not the problem.

The error's `details` field is a `BetaSpendLimitsAdminAPIWritesNotEnabledErrorDetails` object, which carries the same `error_code` value. Her script can match on that string to report this case separately from other failures.